**Court status reports from `/legal-clinic:status court`: always flagged when the formal queue is on?**

Yes. Under the supervision routing of the `status` skill in Anthropic's legal-clinic plugin (claude-for-legal repository), a court-ready status report is always flagged if the clinic's formal review queue is enabled. The reason the skill gives is that the report is a court filing. The condition is part of the rule, since the word "always" is tied to the formal queue being enabled. This routing follows the clinic's config file at `~/.claude/plugins/config/claude-for-legal/legal-clinic/CLAUDE.md`. The wording is firmer than for client-facing updates, which are only usually a flag trigger.